Guardrails and message checks are covered by a group of tools in one Claude marketplace plugin. The guardrail tools are `list_guardrails`, `list_agent_guardrails` and `get_guardrail`, while message checks have `list_message_checks`. This set is part of the tool list for Lorikeet, a plugin on claude.com whose tagline is "A universal concierge for complex businesses".